**Can I treat "no threads working" as the moment a workflow session goes idle?**

No. A Claude Managed Agents (beta) session stays `running` for as long as a dynamic workflow run is running, even during stretches when none of the run's threads is working. The only `session.status_idle` possible in that period carries `requires_action`, sent when no thread is working and one is waiting on your client. The end of the run doesn't bring idle right away either. The agent receives a notice that the run ended, and the session usually remains `running` through the agent's turn on it. A `requires_action` or `retries_exhausted` idle can come before that turn, and an interrupt or the budget can hold the notice back.